`files-api-2025-04-14` is the beta header that belonged to the Claude Files API before it came out of beta. New code written with the Anthropic Go SDK (1.65.0 or later) leaves this header off and calls `client.Files` directly. Where an existing Go program still sends `files-api-2025-04-14`, it should be migrated so that the header is no longer attached to its requests.